The maintainer of an upgrade assistant for a web framework, built on the Claude API, opens an audit note about her eval, the scored test set with an expected answer for each case. It says "some labels may be stale". With three hundred cases, she cannot tell where to begin.

Anthropic's eval health checklist uses that very sentence as its example of a finding that is not actionable. Its actionable counterpart is: "Case 14's expected answer looks stale - the library changed its default in v3". The difference is specificity. The second version names a case and a cause, and the first names neither. The maintainer asks the auditor to rewrite the note on that pattern, giving the ID of each suspect case and the change that made its expected answer outdated, so that she can open each one and check it.